# Lab exercise: compare buffered and fine-grained tool input in Python

In this lab you run one Claude API request twice with the Python SDK and `claude-opus-5-6`, changing a single line between runs. That line, `"eager_input_streaming": True`, is a top-level key of the tool definition, next to `name` and `description`. It turns on fine-grained tool streaming, in which tool input is sent without server-side buffering or JSON validation.

```python
import anthropic

client = anthropic.Anthropic()

with client.messages.stream(
    max_tokens=65536,
    model="claude-opus-5-6",
    tools=[
        {
            "name": "save_chapter",
            "description": "Save a book chapter",
            "eager_input_streaming": True,  # delete for run B
            "input_schema": {
                "type": "object",
                "properties": {"body": {"type": "string"}},
                "required": ["body"],
            },
        }
    ],
    messages=[{"role": "user", "content": "Write and save a long chapter about a lighthouse."}],
) as stream:
    for event in stream:
        if event.type == "input_json":
            print(event.partial_json, end="", flush=True)
    final_message = stream.get_final_message()

for block in final_message.content:
    if block.type == "tool_use":
        print(f"\nFull input: {block.input}")
```

**Run A (field set).** The loop prints each `partial_json` fragment as it is written, starting when the `body` parameter begins. Expect typically longer fragments with fewer mid-word breaks than buffered streaming gives. The printed text is unvalidated and may be partial or invalid JSON.

**Run B (field deleted, no `fine-grained-tool-streaming-2025-05-14` beta header).** The API buffers and validates each parameter value first, so nothing from `body` prints until the whole value has been generated.

**Both runs.** `stream.get_final_message()` is called inside the `with` block, and the complete input is read from `block.input` on blocks whose `type` is `"tool_use"`.

**Caution.** Use a tool that is not strict for this comparison. A strict tool's input can come in larger parts or all at once at the end of the call, even in run A.